**Test plan: verifying credential resolution for the Anthropic SDK and `ant`**

These cases check which credential a deployment uses when Workload Identity Federation (WIF) is configured alongside other sources. The SDK takes the first source that yields a credential, in this order:

1. A constructor argument.
2. `ANTHROPIC_API_KEY` or `ANTHROPIC_AUTH_TOKEN`.
3. The profile named by `ANTHROPIC_PROFILE`, loaded from `<config_dir>/configs/<name>.json`.
4. The federation environment variables.
5. The active profile, taken from `<config_dir>/active_config` or else named `default`.

"Full set" below means `ANTHROPIC_FEDERATION_RULE_ID` (`fdrl_...`), `ANTHROPIC_ORGANIZATION_ID` (a UUID), and either `ANTHROPIC_IDENTITY_TOKEN_FILE` or `ANTHROPIC_IDENTITY_TOKEN`. Each case assumes that nothing else is set.

| Case | Client | Setup | Expected result |
| --- | --- | --- | --- |
| A | SDK | Full set plus an active profile | Federation variables win |
| B | SDK | Full set without the organization ID | Direct federation path does not activate |
| C | SDK | Full set plus a key passed to the constructor | Constructor argument wins |
| D | SDK | Full set, and `ANTHROPIC_PROFILE` names an existing profile | Named profile wins |
| E | SDK | Full set, and `ANTHROPIC_PROFILE` names a missing profile | Error, with no fallback to federation variables |
| F | `ant` | Active profile plus one `ANTHROPIC_GOOGLE_CLOUD_*` variable | Google Cloud settings win |
| G | `ant` | Full set plus one `--google-cloud-*` flag | Federation variables win |

Cases F and G exercise a step in the `ant` CLI's order. Its settings for Claude Models on Google Cloud (Anthropic managed) are the project, the workspace ID and the location, and they sit between positions 4 and 5. A single one of them is enough for the CLI to use these settings, and it then gets its credential from Google Application Default Credentials.